**`mcp-proxy` and `tunnel-client`: recreated together on Docker Compose**

`mcp-proxy` and `tunnel-client` are the proxy and tunnel client containers of a Claude Enterprise MCP tunnel on Docker Compose. After an edit to the files in `config/`, both are created again together, because restarting the proxy alone can cut open calls. Run this in the install's deployment directory:

```bash
docker compose stop tunnel-client &&
  docker compose up -d --force-recreate mcp-proxy tunnel-client &&
  sleep 5 && docker compose logs mcp-proxy
```